Aiko ships a Claude Code plugin that provides an MCP (Model Context Protocol) server for data analysts. One rarely used export tool has a bulky definition, and she wants it to stay out of the context even when the server is configured with `"alwaysLoad": true` to load all its tools at startup.

She can mark that tool in its `_meta` object:

```json
"_meta": {
  "anthropic/alwaysLoad": false
}
```

On Claude Code v2.1.285 or later, the tool then stays deferred, meaning Claude loads it on demand through tool search, despite the server-wide `true`. This holds only when the server is passed with `--mcp-config`, supplied by an Agent SDK application, or provided by a plugin. Her plugin qualifies. If someone adds the same server another way and sets `"alwaysLoad": true`, the export tool loads upfront with the rest.